Continuing to maintain an MCP server, plugin, app, Skill folder, or other software in an Anthropic directory after the rules change counts as agreeing to the new version, and so does continuing to submit. A developer cannot count on a warning beforehand, because Anthropic reserves the right to make modifications at any time and without prior notice. This is how revisions take effect under the Anthropic Software Directory Terms.